**Could restoring a Bundle's repo list from a backup grant something we never intended?**

*I believed the Claude Tag API always rejects outdated repo names, which would make a restore safe.*

It can grant the wrong thing. The Claude Tag API (beta, Claude Enterprise organizations only) does refuse a former name in a Bundle's repository list, but it makes exceptions when something else has taken that name and you're allowed to add it.

For instance, the name is accepted if the original repository was deleted or transferred, or if you also send the renamed repository's current name. An accepted former name grants access to whatever took it, which can be a different repository. Read the current lists with Get Bundle Repositories and compare names with your backup before you send anything.